**Pulling website data into Claude**

Someone who wants to get data out of websites while working with Claude will find a plugin listed for that purpose in the Claude marketplace on claude.com. Its tagline offers a way to "extract data from any website with thousands of tools," and the page lets a visitor add the plugin to Claude. The plugin is Apify, and its listing names 23 tools that come with it.